The `configs` entry for a tool in the agent toolset is where Claude Managed Agents keeps three settings for `web_search` and `web_fetch`. They are `enabled`, which can be set to `false` to turn the tool off, and the two domain lists, `allowed_domains` and `blocked_domains`. These are distinct from `allowed_hosts`, which belongs to the environment's `networking` block rather than to the toolset.